**Extra input in long chats after moving to Claude Sonnet 4.6**

Billed input in a many-turn chat can include material that was never counted before the model changed. Take a support bot that ran on Claude Haiku 4.5 and now runs on Claude Sonnet 4.6 through the Claude API. The old model removed past thinking from the conversation. The new one, like every Claude 4.6 and later model, leaves it in the context and charges for it as input. The added material is the conversation's earlier thinking blocks.